Pitch builder is a pre-built agent reference architecture that Anthropic has shipped for financial services firms using Claude. It belongs to the research and client coverage group of the ten templates. The agent does three things for client meetings: it creates target lists, runs comparables, and drafts pitchbooks. Like the other templates, it packages the skills, tools, and data connections its workflow needs, and firms can customize it.